To reach a BoldTrail contact in writing through Claude, a user can have a text or an email sent to that person. The message waits on the user's review and approval and then goes out right away, since scheduling for a later time is not currently supported. Bulk messaging is also unavailable. These conditions apply to the BoldTrail plugin for Claude.